Kofi maintains CI for a team whose endpoint rules are already written down for Claude Code. Violations have become uncommon, but one slips through now and then, and he wonders where another check would do the most good.

The written rules are a skill, an advisory `SKILL.md` file, and a skill makes violations rare. A hook, a command Claude Code runs on each matching action, makes them close to impossible by catching a violation at the edit. A hook matching `Edit|Write` does not fire when a shell command rewrites the file, so the same check also runs on the pull request, where it catches anything that reached the branch another way:

```yaml
name: API policy
on: pull_request
jobs:
  check-endpoints:          # a required check in branch protection
    runs-on: ubuntu-latest
    steps:
      - uses: actions/checkout@v4
      - run: scripts/check-endpoints.sh claims-api/routes/*.py
```

Kofi points the hook and this job at the same script, with his own path in the last line.